The managing partner of a small fund reads the weekly market slide in about a minute between meetings, and his chief of staff wonders what he will see first.

In S&P Global's funding-digest skill, which produces a single-slide PowerPoint of recent funding activity, the centerpiece is a set of key takeaways. The skill tells Claude to distill the most important signals into 3–5 concise bullet-style takeaways. Each one should be a single sentence, punchy and backed by data.

Two of the skill's own sample takeaways show the intended style:

- "[Company] closed a $200M Series D at $3.5B pre-money, up from $1.8B in its Series C — signaling strong demand for AI developer tools."
- "Down-round activity ticked up: 2 of 6 late-stage rounds priced below prior valuations."

Both put numbers and their meaning in one line. Claude selects the takeaways in Step 5, before the slide is designed.